Static secrets have to be minted, kept in CI, and rotated, and they can leak. One way of authenticating to the Claude API avoids them: the workload sends Anthropic a signed JWT issued by the organization's identity provider, and it receives back an access token that is short-lived and bound to a service account in the organization. Anthropic grants the token after validating the JWT against trust rules set up in the Claude Console. This arrangement is Workload Identity Federation.